A chemistry teaching tool names two backup models in case a student's question is refused. After its slow molecule simulation moved to background execution, requests began returning 400 errors.

The simulation now uses async tools on the Claude Messages API, and server-side fallback works with them under limits. The limits apply to any request with the wait tool, a running result (`status: "running"`) or a late result. In such a request, each model listed in `fallbacks` must support async tools, or the request returns a 400 error. The developer can remove the unsupported model or switch to:

```json
{ "fallbacks": "default" }
```

With that value, the API skips fallback models that lack support. If none is left for the refusal's category, the refusal stands. Retrying in the app's own code has the same requirement: a client-side fallback model must support async tools too.